Marisol has just joined an investment team as a research associate. Her first week brings three chores: find past reports from the firm's research provider, see what that provider has coming up, and get herself a seat at an upcoming discussion. She asks whether one setup can handle all three.

The BWG Global Research plugin for Claude covers each of them. BWG's listing says that users can search its research Library, gain access to its upcoming research schedule, and get themselves added to upcoming forums. One condition applies: access is based on subscription entitlements. What Marisol can do through the plugin therefore depends on what her subscription with BWG entitles her to. The plugin is added through the "Add to Claude" link on its Claude Marketplace page.